Every so often, a wedding-planning assistant fails mid-chat with a 400, although the developer's code never touched the earlier messages. The failures line up with days when the venue partner deploys updates to its remote MCP tool server. The assistant runs on Claude Fable 5.2 with the beta MCP connector, which lets Claude call that server's tools from the Messages API.

On Claude Opus 5.6, Claude Sonnet 5.6, Claude Fable 5.2 and Claude Mythos 5.2, a change to an MCP server's tools counts as a history edit. The next request in a multi-turn conversation can therefore return a 400.

Multi-turn code should pin the tool list. On the Claude API and Claude Models on Google Cloud (Anthropic managed), that means sending beta `mcp-client-2026-09-15` instead of `mcp-client-2025-11-20` on every request and passing each assistant message back unchanged, `mcp_tool_listing` blocks included.